A workspace that uses Enterprise Frontier Safeguards (EFS) must never receive protected health information (PHI). Two reasons apply to this beta feature on Claude Models on Google Cloud (Anthropic managed). EFS isn't a HIPAA-eligible service, and it falls outside your Business Associate Agreement (BAA). Having signed a BAA with Anthropic therefore doesn't make an EFS workspace an acceptable destination for PHI.